**`MessageParamRole.Assistant` in a C# role comparison (Claude API SDK v13)**

`MessageParamRole.Assistant` is the value to compare against when checking for an assistant message in v13 of the C# `Anthropic` SDK (API version `2026-10-21`). Beta messages use `BetaMessageParamRole`.

```csharp
if (message.Role.Value() == MessageParamRole.Assistant) { }
```

`Role` and `Content` are readable on the `MessageParam` union but can't be set, which means a `with` expression has to be applied to the role's class. `TryPickUser`, `TryPickAssistant`, `TryPickSystem`, `Switch`, and `Match` all hand you that class.